**Since the per-code exception classes don't fire during Claude API streaming, are error codes simply unavailable there?**

They can still be present. An error event in a stream can carry an error code, and you read it from the caught error rather than matching on a class. The accessor depends on the SDK:

- Python: `error_code`
- TypeScript: `errorCode`
- C#: `ErrorCode`
- Java: `errorCode().orElse(null)`
- PHP: `getErrorCode()`
- Go: `ErrorCode()`
- Rust: `error_code()`

Compare the value with the code you want. For the monthly spend cap, that is `"enforced_spend_limit_reached"`, written `:enforced_spend_limit_reached` in Ruby, `anthropic.ErrorCodeEnforcedSpendLimitReached` in Go and `ErrorCode::EnforcedSpendLimitReached` in Rust. In Python, inside `except anthropic.APIStatusError as e:`, the test is `if e.error_code == "enforced_spend_limit_reached":`. An event may have no code, so keep a path for that case, and use the latest SDK version.